**Our developers log in to Claude Code with their Claude Console accounts in different ways. Can I still get per-person numbers from the Usage and Cost Analytics API?**

Yes, group by `actor`. In this beta API, `actor` identifies who a request is attributed to, and it is the member no matter how they sign in to Claude Code with their Claude Console account.

The sign-in method changes only `api_key_id`. When Claude Code creates an API key at sign-in, that field holds the key's ID, and the key lives in the Claude Code workspace. After a sign-in without an API key, the field is `null`. A report grouped by `api_key_id` alone can't tell those keyless members apart, while `actor` names each of them.